Three markets landed on a licensing manager's desk in one week: Seoul, São Paulo and Taipei. For each, she must find out what kind of regulatory material she could search in English before briefing her partners.

Rhizome AI, a plugin in the Claude Marketplace, spells this out for its Enterprise accounts, which can search these databases translated to English. For South Korea's MFDS, the listing names reviews, drug/biologic/device regulations, guidance, notifications and clinical trials. For Brazil's ANVISA, it names guidance, legislation, clinical research guidance and CONEP resolutions. For Taiwan's TFDA/CDE, it names guidance, announcements, drug safety communications, regulatory notices and drug/device laws. The three lists differ: reviews appear only under South Korea, and drug safety communications only under Taiwan. All three belong to the 50+ additional databases available to Enterprise accounts, not to the main datasets.